**Are the creation and expiry dates on a retrieved Anthropic API key Unix epoch numbers? My parser assumes integers.**

They are strings in the example response, so an integer parser won't fit. The Retrieve API Key endpoint of Anthropic's Admin API (`GET /v1/organizations/api_keys/{api_key_id}`, called with an Admin API key) returns an `APIKey` object, and its example shows `created_at` and `expires_at` like this:

```json
"created_at": "2024-10-30T23:58:27.427722Z",
"expires_at": "2024-10-30T23:58:27.427722Z"
```

Each timestamp has a date, the letter `T`, a time with six fractional-second digits, and a trailing `Z`. Adjust your code to parse timestamp strings in a form like `2024-10-30T23:58:27.427722Z` for both fields.